What should an apology to a buyer with a broken item actually say? Priya, who ships kitchen gifts from a two-person studio, tends to write five paragraphs and still forget the details. The sample reply in the refund-request example of the ticket-deflector skill, in Anthropic's Small Business plugin, is short and does four things. It apologizes: "So sorry to hear your cutting board set arrived cracked — that's definitely not okay." It states the exact figure, a full refund of USD 64.00 in the made-up data. It tells the customer when to expect the money: "You should see it back on your original payment method within 3–5 business days." It also thanks the customer for reporting the problem and for her patience. The draft is signed with the owner's name, shown as [Owner name], and is presented to the owner for review.